Token counts load but dollar figures are refused in the reporting job of a seed-catalog company that runs on Claude Models on Google Cloud (Anthropic managed). The developer assumed a single permission covered both calls.

On this platform the two endpoints of the beta Usage and Cost Analytics API are authorized separately. `GET /v1/organizations/analytics/usage` needs `usageAnalytics.list`, and `GET /v1/organizations/analytics/cost` needs `costAnalytics.list`. The job's identity must hold both to read tokens and cost. `roles/claude.admin` is the only predefined role that grants these permissions.

The requests go to the platform's organization-level base URL with Google Cloud credentials; an Anthropic Admin API key isn't accepted there. Since this platform has no legacy cost report, `/v1/organizations/analytics/cost` is the endpoint that the job uses for cost.